**Q: I'm new to the Zoom Windows Meeting SDK. How do I create the object that mutes audio or starts a live stream? I can't find a constructor.**

A: You don't construct it. The "Singleton Hierarchy: Navigation Guide", part of the partner-built Zoom plugin in Anthropic's knowledge-work-plugins GitHub repository, explains that the Zoom Windows Meeting SDK uses a service locator pattern. The SDK is a tree of singletons, and you navigate from a root service down to the feature you need. In the guide's words, "You don't construct objects; you traverse to them." To mute audio, for example, you start at the root service `IMeetingService` and move down to `IMeetingAudioController`. To start a live stream, you go from `IMeetingService` to `IMeetingLiveStreamController`.